Starting a session with a depot code attached returns `403` for a dispatcher at a moving company, while the same call succeeds for the engineer beside her. Their crew-assignment agents run on a self-hosted Claude Managed Agents server that forwards the depot code to another service.

The difference is their single sign-on roles. When the server forwards session metadata to other services in request headers or agent tokens, a `developer` can set the forwarded keys to any value, and a `user` who sets one gets a `403` error. The dispatcher is a `user`, and the engineer is a `developer`.

Promoting her is a decision about trust, because the receiving services might rely on those values. Give `developer` only to people trusted to choose them and `user` to everyone else. The two roles otherwise have the same access to agents, sessions, and environments.